**Why organization hooks still run with customizations disabled**

In an organization-managed Claude Code setup, a hook may still fire in a session where your own customizations are turned off. That is expected for command, HTTP, prompt, and agent hooks defined in managed settings. From v2.1.326 onward, it is also expected for the same four hook types in force-enabled plugins, and the organization's mods stay active too. Managed policy, along with managed status line and file-suggestion commands, likewise continues to apply. All of these remain on under `claude --safe-mode`.